**Q: We have about 400 laptops. How do I push one Claude Desktop setup to all of them without touching each machine?**

Use Claude Desktop's MDM (mobile device management) delivery model. An administrator installs Claude Desktop on an admin workstation, builds the organization's full configuration inside the app, exports it as a profile, and deploys that profile across the fleet with Jamf, Intune, Group Policy, or any other MDM. The profile holds the entire configuration, not a pointer to it. Every device that the profile targets receives identical settings, so all 400 laptops match as long as they fall within the profile's scope.